`Tool.AllowedCaller.CODE_EXECUTION_20260120` is the constant that marks a tool for programmatic tool calling in the Claude API Java SDK. It is passed to `.addAllowedCaller(...)` on the tool. The feature is non-beta and relies on `CodeExecutionTool20260120`, `Tool` and `ContentBlockParam`. The next request carries the container id read from the earlier response, named `response` here.

```java
// on the tool
.addAllowedCaller(Tool.AllowedCaller.CODE_EXECUTION_20260120)

// on the next request
.container(response.container().get().id())
```